Midway through an outage, an incident commander realizes the problem is worse than first reported. She needs to raise its severity, hand a role to a teammate who just joined, and catch up on what has been said in the channel, all while coordinating the fix.

The incidents skill in the incident.io plugin for Claude covers both reading and changing incidents in incident.io. The plugin's marketplace listing names what falls under it: status, severity, roles, fields, updates, channel messages and the AI investigation. Because the skill handles changes as well as lookups, her requests about severity and roles sit in the same skill as her request to review channel messages. The listing says to use the skill whenever one is working with an incident in any way, so it applies to her quick questions as much as to her edits.